Priya administers tools for a software company. One small group handles confidential customer escalations and wants Claude to work with one of its systems. So far Priya has refused, fearing that connecting it would open the system to the whole workspace.

Claude Tag allows a narrower setup: a tool can be connected to one private channel alone, in the same way tools are connected to a public channel. Two limits then apply. Only members of that channel can have Claude use the tool. Claude can also do only what the account created for it is allowed to do, and that account is kept to the least access the work needs. Priya connects the system to the escalation group's private channel and restricts the account's permissions. She also reviews membership, because anything that account can read is available to every member through Claude.